When a product using Linked billing (beta) redirects a customer to the approval page, the redirect includes a value starting with `clid_`. The same value accompanies all other requests to Anthropic's authorization server at `auth.claude.com`. It is public rather than a secret. This value is the OAuth app's client ID, and developers find it in the Claude Console at the top of the page for the app.